A lab director complains that automated assistants finish what they are told but chase unpromising approaches, and she asks whether any user has praised a model for choosing well. Jane Street, a global trading firm, has. In Anthropic's case study, what sets Claude Fable apart for Jane Street is "research taste," defined as the judgment to pursue reasonable strategies and produce thoughtful work. The case study lists three behaviors of the firm's agents in this connection: they check their own work, they take on more complex projects, and they stay focused on long-term goals. It adds that Jane Street is bringing agents deeper into its research as their results become more reliable.